An event planning service already lets its assistant call an in-house venue lookup, using a loop that waits for a tool request. After adding internet lookups, the developer expects the stream to halt at the search in the same way and wonders why it keeps going.

In Anthropic's streaming example of the web search tool on Claude Opus 5.6, the Messages API delivers everything in one stream: the search call (a `server_tool_use` block), its results (a `web_search_tool_result` block) and Claude's written answer. The `message_delta` event near the end carries:

```json
{"stop_reason":"end_turn","stop_sequence":null}
```

as its `delta`, and `message_stop` follows. By contrast, the example stream for a developer-defined `get_weather` tool on Claude Opus 5 finishes with `stop_reason` `tool_use`. For a web search stream like this one, the service reads until `message_stop` and has the finished answer from that single request.